# Claude Code in the desktop app for local-only tasks

Claude Code in the Claude Desktop app is the tool to use for new tasks that run only on your computer. Cowork doesn't fill that role where chat and Cowork are combined, meaning the message box has no separate **Chat** and **Cowork** options: there, tasks you start in a conversation run in the cloud on every device. Pro, Max, and Ultra plans also have no setting to choose where a Cowork task runs.